**Doesn't compacting a Claude conversation always destroy the earlier thinking blocks? I thought any rewrite of the history invalidated them.**

Not always. Claude models with preserved thinking, such as claude-opus-5-6 and claude-sonnet-5-5, compare each earlier thinking block with the conversation that produced it. That comparison is called the prefix check. Compaction in the Claude API (beta, header `compact-2026-09-04`) does swap part of the conversation for a summary, but the prefix check accepts that swap when the API itself wrote the summary. So the thinking in turns you keep after the compaction block can remain valid. That depends on further conditions: each compaction runs on a model with preserved thinking, the kept turns follow the summarized messages directly and unchanged, and `system` and `tools` stay the same.